**Q: We've shipped static image overlays on Zoom camera feeds before, and now we want something interactive that our side panel drives. What's the approach, and must it cover the whole picture?**

Use `zoomSdk.drawWebView`. In Zoom Apps SDK camera mode it renders your app's home URL off-screen, and the guide in the Zoom plugin of Anthropic's knowledge-work-plugins repository recommends it for interactive overlays controlled from the sidebar app. The webview can fill the whole camera frame or only part of it. With `rtWidth` and `rtHeight` as the camera frame's dimensions, the guide shows both layouts:

```javascript
// Entire camera frame
await zoomSdk.drawWebView({
  x: 0, y: 0,
  width: rtWidth, height: rtHeight,
  zIndex: 2
});

// Bottom third
await zoomSdk.drawWebView({
  x: 0, y: rtHeight * 0.67,
  width: rtWidth, height: rtHeight * 0.33,
  zIndex: 2
});
```